A reporting script at a ticketing startup loops over Claude's settings for a Slack channel and reads one `type` field for the origin of each. It works for five settings and breaks on the instruction text, where the data has a different shape.

This is expected in the Claude Tag API (beta, Claude Enterprise organizations only). When a channel is read with `include_inherited` set to `true`, the `sources` object gives each setting's origin. Instructions join the text from every level: the organization-wide Slack defaults, the workspace and the channel. Their source is therefore a list rather than a single object:

```json
"instructions": [{ "type": "slack_default" }],
"guest_policy": { "type": "default" }
```

Here only the Slack defaults supply instructions, and the entry is still a list. The script should iterate over `sources.instructions` and treat settings like `guest_policy` as single objects.